"Link Opens in Wrong Context" is one of the issues on the Android troubleshooting page of the Zoom plugin's virtual-agent skill, published in Anthropic's knowledge-work-plugins repository. Its advice has two parts. The developer should implement both `shouldOverrideUrlLoading` and multi-window behavior, rather than only one of them. The developer should also distinguish the `_self` and `_blank` paths explicitly.